Someone who wants a short answer one minute and a full research report the next no longer has to decide whether the job belongs in chat or in Claude Cowork. Both requests go into one conversation, and Claude can pick the tool, whether the result is a reply, a spreadsheet, or a presentation. This is the new Claude experience, which removes the distinction between Cowork and chat and opens Cowork-only abilities to every conversation. Pro, Max, and Ultra accounts receive it in stages, while Team and Enterprise plans have it where Chat and Cowork unified is on.